**Asking Claude about an event from August 2026**

Whether August 2026 falls inside a model's dependable range of knowledge varies across the Claude lineup. For Claude Sonnet 5.6 and Claude Opus 5.6, knowledge is most extensive and reliable through October 2026, which includes that month. For Claude Fable 5.2 and Claude Haiku 5.5 the corresponding date is June 2026, which comes before it. This date is called the reliable knowledge cutoff. Claude Haiku 5.5's training data cutoff is June 2026 as well.